# Compatibility table: where Claude Managed Agents workflow runs are available

A workflow run is one execution of a program that an agent writes to run many agents and combine what they return. The tables below list the platforms and models that support workflow runs in Claude Managed Agents.

## Platforms

| Platform | Status |
|---|---|
| Claude API | beta |
| Claude Platform on AWS | beta |
| Claude Models on Google Cloud (Anthropic managed) | beta |

All three platforms carry the beta status. The beta header is `managed-agents-2026-04-01`.

## Models by family

| Family | Supported model IDs |
|---|---|
| Fable | `claude-fable-5-2`, `claude-fable-5-1`, `claude-fable-5` |
| Mythos | `claude-mythos-5-2`, `claude-mythos-5-1`, `claude-mythos-5`, `claude-mythos-preview` |
| Opus | `claude-opus-5-6`, `claude-opus-5-5`, `claude-opus-5`, `claude-opus-4-8`, `claude-opus-4-7`, `claude-opus-4-6`, `claude-opus-4-5-20251101` |
| Sonnet | `claude-sonnet-5-6`, `claude-sonnet-5-5`, `claude-sonnet-5`, `claude-sonnet-4-6` |
| Haiku | `claude-haiku-5-5`, `claude-haiku-4-5-20251001` |

Two of these IDs end in a date: `claude-opus-4-5-20251101` and `claude-haiku-4-5-20251001`. Copy them with the suffix. The Mythos family also includes one ID with no version number, `claude-mythos-preview`.

## Data retention

Zero data retention (ZDR) does not cover this feature, with one exception: self-hosted Managed Agents under Legacy ZDR. A session is a stateful resource, and that holds for a session that has workflow runs as well. Its transcript stays stored until you delete it.